A developer at a logistics firm is building a table of which skill files staff have saved to their own computers. Some rows show a version and others are blank, so she suspects her parser is dropping data.

Her parser is probably fine. Her data comes from the Claude API's compliance activity feed, where a `claude_skill_downloaded` activity records a member explicitly downloading a skill's files to their device. Its `skill_version` field gives the version that was downloaded, but the field is optional and is unset for an unversioned skill.

```
GET /v1/compliance/activities?activity_types[]=claude_skill_downloaded
```

She should make the version column nullable and identify each skill by `skill_id`. Background syncs to the Claude apps, viewing a skill in the app, and services reading a skill on the member's behalf are not recorded as downloads.